An accountant's automation agent contacts one host only during the month-end close, and a cleanup report now lists that access as unused. The report comes from the openshell-policy quickstart in anthropics/claude-quickstarts, where the engineer who looks after the agent ran:

```sh
agentpolicy shrink --profile <name>
```

Shrink prints, as a diff of the profile's `policy.yaml` (the network policy new sessions start with), the starting grants that no session used in the window, which is 14 days by default. If the evidence of use has holes, it refuses instead of proposing removals.

A rule used less often than the window, such as a monthly job's, looks unused even though it is needed. The engineer keeps the month-end rule by not applying that part of the diff.